"Never schedule under-10s after 7 p.m." was added partway through a youth football league's fixture chat on `claude-mythos-5-1`. A summary absorbed it, and the developer must put it back without spoiling Claude's recent reasoning about pitch clashes.

After compaction on the Claude API (beta, header `compact-2026-09-04`), an instruction, an effort level or a tool change can be restated in a system message. The next request's `messages` run in this order:

1. The compaction block holding the summary.
2. The kept turns that follow it, if any.
3. The organiser's new `user` message.
4. The `role: "system"` message with the 7 p.m. rule.

Later requests leave these entries as they are and add new turns after the system message. Position matters on a model with preserved thinking: a system message placed before or between the kept turns invalidates every kept thinking block after it.